Memory edits that a self-hosted Claude Managed Agents worker (beta) can't upload within a closing window of at most 60 seconds never reach the memory store. The window opens when the session ends, or when it has sat idle for as long as the worker's idle limit allows, which is also 60 seconds unless changed. Once the window closes, the worker removes the store directories it created for that session. This closing step is called the final sync.